Lena has edited her clone of Anthropic's commerce-agents repository and wants to know whether she broke anything. Three commands check progressively more:

```bash
ruff check . && ruff format --check . && pytest && python scripts/check.py
python scripts/verify_all.py
python scripts/smoke_chat.py --vertical travel
```

The first line lints, checks formatting, runs the tests and runs the check script. `verify_all.py` does all of that plus deploy dry runs and web builds. `smoke_chat.py` holds one live conversation, so it needs an API key. She gets pytest and ruff from `requirements-dev.txt`.

The repository's CI installs from that file on two Python versions and builds the eight web apps. It also checks that the package names stay unregistered on the public index, because the pin files install those packages from their directories and never from the index.